**Q: Which fields get pulled from each account during prospect intake?**

The prospect-intake skill in Anthropic's Claude for Financial Advisors plugin uses one per-account extraction schema:

- Account type or registration (401(k), IRA, brokerage, etc.), and the custodian or provider if shown
- Holdings: ticker or fund name, shares or units, current value, and cost basis if present
- Fees visible on the statement
- The statement or export date
- Any restrictions noted, such as employer plan in-service withdrawal rules or vesting

Each `statement-extract` subagent, which reads one of the prospect's files, works to this schema. Claude follows the same list by hand if the subagent is unavailable.